**I'd like to try memory stores with a self-hosted Claude Managed Agents worker. My spare machine runs Windows. Will that do, and is there any setup before I launch the worker?**

Windows won't work for this. Memory stores on a self-hosted worker require a POSIX host, which means Linux or macOS only, and a case-sensitive filesystem is recommended. The SDK worker, `EnvironmentWorker`, downloads each attached store into a directory beneath `/mnt/memory/`, so create that parent directory and take ownership of it before the worker starts:

```bash
sudo mkdir -p /mnt/memory && sudo chown "$USER" /mnt/memory
```

Stop at the parent. The worker makes each store's own subdirectory when a session begins.